**Finding out who is locked out right now**

It is the last week of the quarter, and Thandiwe, who administers her accounting firm's Claude apps gateway, wants to know which staff can't use Claude Desktop because they have spent their allowance. So far she has been posting in the team chat and asking affected people to reply.

The **Apps gateway admin** page gives her the answer. In Claude Desktop 20.10192.0 or later, it shows how many users a spend limit blocks at the moment, if the gateway's version supports that. Clicking the number lists those users.

She finds **Apps gateway admin** in Claude Desktop's account menu, where members of the gateway's `admin_groups` also see the count of open requests for higher limits. If the blocked-user number is missing, she checks both her app version and the gateway's version.